Out of the box, the beta file checks in Inference hooks (Claude Enterprise) give the AI security server 10,000ms per file verdict and use a 30 MB size limit, where a MB equals 1,048,576 bytes. Both defaults are also the maximums: time can drop to 1ms, and size to 1 in whole numbers. Sending the file frame uses part of the time, and missing the deadline is treated as an unreachable server. The fields are **File verdict timeout (ms)** and **Largest file size (MB)**, editable before **Check files** is turned on.